**Q: What does the Zoom plugin's WebSocket example do when the socket drops? I'm worried it would reconnect with the old token.**

It waits 5 seconds and connects again with a newly requested token. In the Zoom plugin guide "Retrieve Meeting Details and Subscribe to Events," the `close` handler calls `setTimeout(connectWebSocket, 5000)`, and `connectWebSocket` calls `getAccessToken()`, the Server-to-Server OAuth helper, every time it runs. The function also registers handlers for `open`, `error` and `message`, the last of which parses the data with `JSON.parse` and passes it to the event handler.

```javascript
async function connectWebSocket() {
  const accessToken = await getAccessToken();
  const subscriptionId = process.env.ZOOM_WEBSOCKET_SUBSCRIPTION_ID;
  const wsUrl = `wss://ws.zoom.us/ws?subscriptionId=${subscriptionId}&access_token=${accessToken}`;

  ws = new WebSocket(wsUrl);

  ws.on('open', () => {
    console.log('✅ WebSocket connection established');
  });
  ws.on('message', (data) => {
    const event = JSON.parse(data);
    handleWebSocketEvent(event);
  });
  ws.on('close', () => {
    console.log('❌ WebSocket connection closed. Reconnecting...');
    setTimeout(connectWebSocket, 5000);
  });
  ws.on('error', (error) => {
    console.error('WebSocket error:', error);
  });
}
```